A backend engineer reading a carrier demo wonders where the shopping assistant learns whether a customer can upgrade, and where the plan details shown to the shopper come from. In the telecom example of Anthropic's anthropics/commerce-agents repository, both come from `api/mock_telecom.py`.

That file defines `MockTelecom`, the example's `StorefrontBackend`, which works over the fixture data of the demo carrier ACME Mobile. It has two further jobs. `get_account_context` supplies the account context that the agent reads every turn: upgrade eligibility, trade-in, and bill. `get_disclosure` supplies the service facts behind `present_disclosure`; the storefront shows a plan's service facts before the plan goes in the cart.

To trace the answer to "Am I eligible to upgrade my ACME Phone 4 yet?", the engineer should start at `get_account_context`. For a plan's service facts, the place to look is `get_disclosure`.